A research librarian named Tomás runs a small assistant that looks things up online through Anthropic's API. He cares only about the caps on those lookups and would like his Terraform output to leave out everything else.

He can narrow the result with `group_type`, an optional string argument of the `anthropic_rate_limits` data source in the Anthropic Terraform provider (public beta). Rate-limit entries belong to groups, and this argument filters the entries by group type. It has six available values: "batch", "files", "model_group", "skills", "token_count" and "web_search". The last one stands for the Messages API web search tool, which is what Tomás needs:

```hcl
data "anthropic_rate_limits" "search" {
  group_type = "web_search"
}
```

If he later wants the limits on uploaded documents, he changes the value to "files", the group type for the Files API.